# Linking Qt5 in a Zoom Video SDK project on Linux

A Linux project built on the Zoom Video SDK depends on five Qt5 shared libraries: libQt5Core.so.5, libQt5Gui.so.5, libQt5Network.so.5, libQt5Qml.so.5 and libQt5Quick.so.5. Where these files come from matters. The Qt5 dependencies guide in the partner-built Zoom plugin (in the video-sdk skill, in Anthropic's knowledge-work-plugins repository on GitHub) marks one point as critical: the Zoom SDK needs the specific Qt5 libraries that are bundled with it, and system Qt5 should not be installed.

The CMake configuration that the guide gives has two parts, and both refer to the SDK library directory, `lib/zoom_video_sdk`. The first part handles linking. `link_directories` names the directory, and `target_link_libraries` lists `videosdk` along with one name for each of the five required Qt5 libraries.

```cmake
link_directories(${CMAKE_SOURCE_DIR}/lib/zoom_video_sdk)

target_link_libraries(${PROJECT_NAME}
    videosdk
    Qt5Core Qt5Gui Qt5Network Qt5Qml Qt5Quick
)
```

The second part sets the RPATH, a library search path recorded in the built program. It uses `set_target_properties` on the project target and assigns two properties, `BUILD_RPATH` and `INSTALL_RPATH`, the same value.

```cmake
set_target_properties(${PROJECT_NAME} PROPERTIES
    BUILD_RPATH "${CMAKE_SOURCE_DIR}/lib/zoom_video_sdk"
    INSTALL_RPATH "${CMAKE_SOURCE_DIR}/lib/zoom_video_sdk"
)
```

Both blocks belong in CMakeLists.txt. The directory path appears three times across them, once for linking and twice for RPATH, and it is written relative to `${CMAKE_SOURCE_DIR}` each time.